**What sandboxed code can reach, and which workspace it falls under**

Code that Claude runs in Anthropic's sandbox is cut off from the host machine and from every other container, because isolation from both is complete. The files it can touch are confined to the workspace directory. Scoping follows the model of the Files API, where the request's workspace sets the scope. These properties hold for the containers behind the code execution tool on the Claude API.